A warehouse supervisor posts a weekly chart in which on-time orders are green and late orders are red, and one of the forklift drivers says the two look alike to him. The data-visualization skill in Anthropic's Data Analyst plugin warns against this design in its color principles, under the heading "Avoid red/green only." The reason it gives is that 8% of men are red-green colorblind. Its recommendation is to use blue/orange as the primary color pair, so the supervisor could redraw on-time orders in blue and late orders in orange. The skill's accessibility guidance adds that color alone should never distinguish data series, and suggests pattern fills, different line styles or direct labels, any of which the supervisor could add to the chart as well.